A developer who wants to log the `anthropic-organization-id` header of a Claude API response, or the `anthropic-workspace-id` header, needs access to the raw response. Ruby code handles this with middleware. In every other SDK a raw-response accessor does the job. Go passes `option.WithResponseInto()`, PHP uses `->raw`, and Rust calls `.with_response()`. For Python the name is `with_raw_response`, for C# it is `WithRawResponse`, for Java `.withRawResponse()`, and for TypeScript `.withResponse()`.